**Claude Tag API namespace, language by language**

`client.beta.organization.claude_tag` is the SDK's base spelling for the endpoints of the Claude Tag API, a beta restricted to Claude Enterprise organizations. Six languages write it their own way:

| Language | Namespace |
| --- | --- |
| TypeScript | `client.beta.organization.claudeTag` |
| C# | `client.Beta.Organization.ClaudeTag` |
| Go | `client.Beta.Organization.ClaudeTag` |
| Java | `client.beta().organization().claudeTag()` |
| PHP | `$client->beta->organization->claudeTag` |
| Rust | `client.beta().organization().claude_tag()` |

Calls made through any of these send the `anthropic-version` and `anthropic-beta` headers automatically.